While reviewing a teammate's weather-data tools, Fatima notices three habits: machine-readable results with no text copy, an output format declared on a tool that sometimes returns prose, and failures that say only "error".

Each habit conflicts with the quality checklist in the mcp-builder skill's Node/TypeScript SDK v2 guide, in the anthropics/skills repository, which covers Model Context Protocol (MCP) servers.

A tool result that includes `structuredContent`, the structured data field, should also include the same data serialized as JSON text. `outputSchema` belongs only on tools that always return JSON, so the tool that sometimes answers in prose should not declare one. Error messages should say two things: what went wrong and how to recover. Fatima asks her teammate to add the JSON text, remove `outputSchema` from the mixed tool, and rewrite each failure message with a cause and a recovery step.